Fewer header choices apply to Claude Platform on AWS and Microsoft Foundry than to the Claude API when a Messages API request uses the MCP connector, Claude's beta feature for remote Model Context Protocol (MCP) servers. Such a request requires a beta header, which opts it into a feature outside the standard API. The Claude API lists three values, while AWS and Foundry list two and leave out `mcp-client-2026-09-15`. The two that remain are `mcp-client-2025-11-20` and `mcp-client-2026-11-21`, and either one satisfies the requirement.